**Q: While checking report summaries from Claude Fable 5.1, I found whole sentences lifted from the originals and presented as the model's own words. We rarely saw that on Claude Fable 5. Did we break something?**

Likely not. When summarizing documents, Claude Fable 5.1 is more likely than Claude Fable 5 to reproduce passages of the original text without marking them as quotations.

The remedy is to show the model what a good answer looks like. Add one complete example to the system prompt with three parts: the user's request, a correct response, and a sentence explaining why that response is correct. A good sample response restates the material in the assistant's own indirect speech and puts quotation marks around the short phrase it keeps verbatim.